At a food-delivery company, an on-call engineer replaced the credential for a manually provisioned Claude Platform MCP tunnel (research preview) in the Claude Console and planned to update the cluster after lunch. A node drain happened in between, and the rescheduled pod could not reconnect.

Clicking **Rotate token** invalidates the current tunnel token immediately. Until the `mcp-tunnel-token` Secret is updated and the rollout completes, any pod that restarts with the old token cannot reconnect, whether the cause is an eviction, a node drain or an out-of-memory (OOM) kill.

The fix within manual mode is to update the Secret promptly after rotating and run `kubectl -n mcp-tunnel rollout restart deploy/mcp-tunnel`. For stricter availability requirements, the Anthropic Helm chart's programmatic access mode fits better: it authenticates through Workload Identity Federation, and the chart handles the rotation atomically.